# Support ticket: "our tool was called but never ran"

**Product:** Claude Managed Agents (beta), dynamic workflows, Python SDK.

**Report.** A developer's agent uses a custom tool (one that the client executes) to publish finished summaries, under the `always_ask` permission policy. The stream shows an `agent.custom_tool_use` event, but the tool function is never invoked and the script does not return. These two cases appear in the loop's `match event.type:`, where `open_runs` is the set of open workflow run IDs:

```python
case "agent.custom_tool_use" if event.evaluated_permission == "allow":
    result = call_tool(event.name, event.input)
    # then send the user.custom_tool_result
case "session.status_idle":
    if not open_runs and event.stop_reason.type == "end_turn":
        break
```

**Reply.** Both cases are working as written. The first handles only permitted calls: check for `"allow"`, run the tool, send a `user.custom_tool_result`. Your event carried `evaluated_permission` of `ask`, meaning that it is paused for confirmation, so the guard did not match and nothing ran or was answered. The TypeScript equivalent, `if (event.evaluated_permission !== "allow") break;`, skips such a call too.

The second case explains the hang. When no thread is working and one waits on your client, the session can idle with `requires_action`. The loop exits at an idle only if `open_runs` is empty and the stop reason is `"end_turn"`, so it keeps waiting. It would also wait at `budget_reached` or `retries_exhausted` until you add handling in that branch.

**Fix.** A paused call waits indefinitely until something answers it. Add a separate branch for each `agent.tool_use`, `agent.mcp_tool_use` or `agent.custom_tool_use` whose `evaluated_permission` is `ask`. Deny when nobody is available to decide. Do not write a branch that approves everything, because that converts `always_ask` into always allow. Calls under `auto` with no determination pause in the same way.